Two teams on the same cloud can face different retirement dates for one Claude model. On AWS, Claude Platform on AWS follows Anthropic's published schedule, whereas Amazon Bedrock keeps a schedule of its own. On Google Cloud, the Anthropic managed offering of Claude Models follows Anthropic's dates and the Google managed offering sets its own. The Claude API and Microsoft Foundry are the other two platforms that Anthropic's deprecation and retirement dates cover.